Network quality in the Zoom Video SDK for Web is rated on a scale from 0 to 5. A level of 5 is excellent and 1 is bad, while 0 means that the quality is unknown. The rating arrives in the `level` field, next to a numeric `userId` and a `type` of `'uplink'` or `'downlink'`. The Zoom plugin in the anthropics/knowledge-work-plugins repository names the event that reports these changes `network-quality-change`.

```javascript
client.on('network-quality-change', (payload) => {
  if (payload.level === 1) {
    console.log(payload.userId, payload.type); // bad quality
  }
});
```